A US Data Zone Standard deployment is the Microsoft Foundry deployment type in which Claude inference stays within the United States. You create one by choosing **Data Zone** for **Region scope** in the deployment settings, and that value applies only to deployments hosted on Azure. Claude Opus 5.6 cannot be deployed this way, because it is hosted on Anthropic only. For a US Data Zone deployment, or for Azure hosting in general, select a model that is hosted on Azure.